The prototype that Lucía's Working Group has been building in its own `experimental-ext-<name>` repository is ready for real users of the Model Context Protocol (MCP). A teammate suggests adding a folder for the next maturity level right there.

SEP-3392 (Extension Lifecycle, created 2026-09-25) requires a different step. Everything in an experimental repository is Experimental, so an extension enters Beta, the stage meant for real usage, by moving into an `ext-<area>` repository under `specification/beta/`. The move follows acceptance of an Extensions Track SEP. The destination is either an existing repository for the area or a new one that the Core Maintainers create. They MAY create it by renaming the experimental repository, which is what they did for `ext-tasks` and `ext-skills`. Lucía's group should check whether a repository for its area exists and otherwise ask the Core Maintainers for one.